**Inspecting, changing or removing one telemetry destination**

Three tasks on a registered OpenTelemetry destination each have a Claude API endpoint. Checking its latest delivery results, state and configuration is Retrieve a Telemetry Destination, a `GET`. Altering the workspaces it covers, its state or its settings is Update a Telemetry Destination, a `POST`. Removing it, which also removes its workspace list, is Delete a Telemetry Destination, a `DELETE`. All three use the path `/v1/organizations/telemetry_destinations/{destination_id}`.